**No configuration error doesn't prove the directories are separate**

Imagine `/task/downloads` is a symlink to `/task/uploads`. The two paths look distinct, and the beta browser toolset in the Python and TypeScript SDKs may accept them, since its validation can overlook a symlink. Avoid any link that merges the directories or places one inside the other. Direct overlap is caught: a configuration error is raised when `download_dir` (TypeScript: `downloadDir`) equals, lies within, or encloses an entry of `upload_roots` (`uploadRoots`). Both options belong to the file policy, `BetaLocalFilePolicy` or `BetaNodeFilePolicy`.